Checking a résumé-building agent currently means keeping a file browser open beside the eval report and guessing which PDF came from which reply. The developer also pastes the model's reasoning into the message text, which buries the actual answer.

Claude Platform's hillclimb report has a field on the transcript's `Turn` object for each problem. A file that the model wrote, or a plot that it generated, goes in the `attachments` of the turn where it was produced or consumed, and it renders beneath that turn's content. Extended thinking from an assistant turn goes in `thinking`, shown as a collapsible block.

```json
{
  "role": "assistant",
  "content": "Here is the one-page version.",
  "thinking": "Trim the two oldest jobs to fit.",
  "attachments": [{ "kind": "pdf", "ref": "outputs/resume.pdf" }]
}
```

`ref` here is relative to the flow root. Files under 2 MB are inlined, and larger ones become a download chip.